An engineer who manages developer machines at a marketing agency prefers to install tools through Homebrew, and she asks whether QuickDesign's terminal client is available that way. The README roadmap for @quickdesign/cli places a Homebrew tap in v1.0, together with plugins and opt-in telemetry. Opt-in means that telemetry would be something the user chooses to enable. All three items are plans, because the roadmap does not mark v1.0 as complete, whereas v0.1, v0.2 and v0.3 carry check marks. The `quickdesign` binary ships through npm and requires Node.js ≥ 18.17, so she installs it on each machine this way and runs the one-time setup:

```bash
npm install -g @quickdesign/cli
quickdesign init
```